After fixing a single typo near the top of a long prompt, the maintainer of a crossword clue writer finds that the next call reuses nothing, even though the block she marked near the end is untouched. Claude prompt caching behaves this way by design. The entry written at a `cache_control` breakpoint is a hash of the prefix, and that hash is cumulative: it covers everything up to and including the breakpoint block. Changing any block at or before the breakpoint produces a different hash on the next Messages API request, so the old entry no longer matches.

With her breakpoint on block 6, an edit to block 1 alters the hash just as an edit to block 6 does. Content after block 6 is outside that hash. Text that she expects to change often belongs after the breakpoint, with the fixed clue-writing rules before it.